# Recipe: print a Claude response that mixes thinking, tool calls and text

**Problem.** A Claude API request that combines tools with adaptive thinking returns several kinds of content block, and a Python console agent has to show each kind.

**Solution.** Iterate over `response.content` and match on `block.type`. Here `get_record` is a tool definition with one string input, `id`, and `messages` is the conversation list.

```python
response = client.messages.create(
    model="claude-opus-5-6",
    max_tokens=16000,
    thinking={"type": "adaptive", "display": "summarized"},
    tools=[get_record],
    messages=messages,
)
for block in response.content:
    match block.type:
        case "thinking" if block.thinking:
            print(f"[thinking] {block.thinking}")
        case "tool_use":
            print(f"[tool_use] {block.input['id']}")
        case "text":
            print(f"[text] {block.text}")
```

**Which field belongs to which block.** A thinking block keeps its text in `block.thinking`, a tool call keeps its arguments in `block.input`, and a text block uses `block.text`. The guard `if block.thinking` passes over thinking blocks that carry no text. Setting `display` to `"summarized"` is what gives them text to print.

**Why matching beats indexing.** Code that treats the first block as thinking fails when a response has none. In Anthropic's inventory example on `claude-opus-5-6`, whose output is illustrative, the question "How about MUG-9? Can both share one order?" first produces only `[tool_use] MUG-9`. A `[thinking]` line appears once the record comes back. The `match` above prints both responses correctly, and appending `response.content` whole to the history works for both without an extra branch.

**Caution.** The length of a `[thinking]` line is no guide to spending, because summaries don't show what the thinking cost. Those figures are token counts in `response.usage`, namely `output_tokens` and, when `output_tokens_details` is present, its `thinking_tokens`.